**`app.all`, `streamable_http_path` and the MCP route**

`app.all` (TypeScript) and `streamable_http_path` (Python) set the route in the example servers of the Model Context Protocol (MCP) authorization tutorial for protocol revision 2026-07-28. If the deployed server URL has a path other than `/mcp`, change the path given to `app.all`, or the `streamable_http_path` argument of `mcp.run`. The C# example needs no separate edit because it derives the route from the URL:

```csharp
var mcpPath = new Uri(mcpServerUrl).AbsolutePath.TrimEnd('/');
```